**Q: Claude Code installed fine on my home laptop, but at the office the install fails with `SELF_SIGNED_CERT_IN_CHAIN`. Why would the network make a difference?**

A corporate proxy that performs TLS inspection can break the Claude Code install with TLS errors. Typical messages include:

* `unable to get local issuer certificate`
* `unable to verify the first certificate`
* `SELF_SIGNED_CERT_IN_CHAIN`

The remedy is to make the install download trust your proxy's certificate authority (CA). On macOS and Linux, point `CURL_CA_BUNDLE` and `NODE_EXTRA_CA_CERTS` at a PEM file containing the proxy's root CA certificate before running the install script. With the Windows PowerShell installer, the proxy's CA certificate has to be in the Windows certificate store. Your IT team can supply the PEM file or add the certificate.